A model-switch request on the Claude API, meaning the first call that sends an ongoing conversation to a different model, follows a fixed pattern under preserved thinking. It carries the same `messages` that any other model in the route would get, with every thinking block still in place. It also keeps the preserved-thinking beta header and the `block_binding` field. A single difference in `messages` is permitted: when the target model doesn't accept `role: "system"` messages, they are left out of that model's requests.